**The `caller` field on computer tool use blocks (Claude API, beta Messages)**

`caller` is an optional field of type `BetaToolUseCaller` on the tool use blocks of the Claude API's beta computer toolset, which are the objects that represent calls to actions such as `key`, `hold_key`, `double_click` and `left_click_drag`. It reports "Which party invoked the tool call: the model directly, or a server tool on its behalf." Because the field is optional, a block may come without it. The declaration reads:

```
caller: optional BetaToolUseCaller
```